Exit code 2 from the first run of `runner-scaffold.mjs`, the Claude API skill's eval runner template, is the expected signal of its harness-integrity gate. No approved sha of the harness has been recorded at that point, so the script exits. The condition clears after one run with `--approve-harness`. That flag belongs to the human user; the AI agent building the eval does not pass it.